**Handover memo: taking over upkeep of our Claude Enterprise MCP tunnel**

You now look after the tunnel that lets Claude reach the MCP servers in our network. These duties fall on our organization rather than on Anthropic.

**Secrets.** The connect token, the setup token, and the TLS private keys must be protected with our secrets-management controls. The connect token, the proxy's server certificate, and the certificate authority (CA) have to be replaced in time, so track their expiry dates. We also answer for all content and traffic that passes through the tunnel.

**The CA check.** Run it after any setup and on a recurring schedule. Print the CA fingerprint of every install of the tunnel, then compare the results with **Certificates** on the tunnel's page in **Organization settings > Tunnels**. "Every install" includes stopped ones and ones that share a cluster or host with another install.

Point the fingerprint step at the right install each time:

| Deployment | What identifies the install |
| --- | --- |
| Helm | Its own name and its own cluster context |
| Docker Compose | Its own deployment directory |

A host that was added to an existing deployment uses the CA of its first host. Seeing the same fingerprint from both hosts is expected.

**Suspected compromise.** If you have reason to think that the tunnel is compromised, our Anthropic account team has to hear about it. That notification is our responsibility.